Anthropic's brand-guidelines skill, part of the anthropics/skills repository on GitHub, defines three accent colors and ranks them. Orange, with the hex code `#d97757`, is the primary accent. Blue, `#6a9bcc`, is the secondary accent. Green, `#788c5d`, is the tertiary accent. The skill lists these separately from Anthropic's four main colors, which are Dark, Light, Mid Gray and Light Gray.